**My probe on the Claude Code self-hosted runner's `/healthz` stayed green for an hour while the runner couldn't pick up work. Is the endpoint broken?**

It's behaving as designed. A runner in a Claude Code self-hosted environment (public beta on Team and Enterprise plans) starts serving `GET /healthz` on its configured health port once it has registered and finished its startup checks. After that point, it answers `200 OK` as long as the process is alive, no matter what state its poll loop is in.

A plain HTTP probe on that endpoint can therefore tell you only that the process has died. To notice polling trouble, look at the JSON body, for example by alerting on `last_poll_age_ms`, the time since the last successful poll.